**Q: Our Android app crashes inside the Zoom SDK, and a colleague mentioned our build's code shrinker. How do we deal with that, and how do we see the crash?**

Your colleague probably means ProGuard or R8, the Android code-shrinking tools. The SDK logs reference in the Zoom plugin for Claude, in Anthropic's knowledge-work-plugins repository, lists enabled ProGuard as a possible cause of a Zoom SDK crash and says to disable ProGuard/R8 for Zoom SDK classes. It does that with two rules in `proguard-rules.pro`:

```
-keep class us.zoom.** { *; }
-keep interface us.zoom.** { *; }
```

To check for crashes on Android, the reference reads logcat with this command:

```
adb logcat -s ZoomSDK:V
```